# Design note: approving a custom tool in the Claude Agent SDK for Python

**Context.** Our service offers Claude one Python function of its own, known as a custom tool, and we want it to run without a permission prompt.

**Decision 1: use `ClaudeSDKClient`.** This client supports bidirectional, interactive conversations with Claude Code. Custom tools and hooks, both definable as Python functions, are what it enables beyond `query()`.

**Decision 2: define, register and pre-approve.** The `@tool` decorator takes a name, a description and an input schema, and the decorated async function returns a dict with a `content` list.

```python
from claude_agent_sdk import tool, create_sdk_mcp_server, ClaudeAgentOptions

@tool("greet", "Greet a user", {"name": str})
async def greet_user(args):
    return {"content": [{"type": "text", "text": f"Hello, {args['name']}!"}]}

server = create_sdk_mcp_server(name="my-tools", version="1.0.0", tools=[greet_user])

options = ClaudeAgentOptions(
    mcp_servers={"tools": server},
    allowed_tools=["mcp__tools__greet"]
)
```

The entry `mcp__tools__greet` combines `tools`, the key in `mcp_servers`, with `greet`, the tool's name. It pre-approves the tool and has no say over whether the tool is available.

**Rejected assumption.** An early draft claimed that a one-item `allowed_tools` list would confine Claude to our tool. That is wrong. Claude has the full Claude Code toolset by default, including Read, Write, Edit and Bash, and `allowed_tools` removes nothing from it. The option is a permission allowlist: what it lists is auto-approved, and what it omits remains available, with `permission_mode` and `can_use_tool` making the decision.

**Follow-up.** Any built-in tool that the service must not run is to be blocked with `disallowed_tools`.